Calls that are still open when a tunnel client stops get one minute to end on a default Helm install of the Claude Enterprise MCP tunnel stack. An operator who wants to give such calls longer can stretch the period to five minutes, or 300 seconds, and no further. The Helm value that replaces the 60-second default is `gateway.drainSeconds`.